**Same effort name, same reasoning?**

*If both models list identical effort levels, a side-by-side test at one level is apples to apples, isn't it?*

Not quite. Effort is the setting that influences how much the model thinks, and Claude Opus 5.6 and Claude Opus 5.5 do share the same five levels. A level doesn't mean the same amount of thinking on each model, though, so a matching label isn't a matching workload.

Start Claude Opus 5.6 at `medium`, which is the default on both models, then test several levels on your own tasks. This difference raises no API error, so testing is how you find the level that suits your application.